HTTP separates widely shareable responses from restricted ones with `Cache-Control: public` and `Cache-Control: private`. The Model Context Protocol (MCP), in version 2026-07-28, draws an analogous line for results a client can cache, such as those for `resources/read` and `resources/templates/list`. The server states the intended reach of the cached response by choosing `"public"` or `"private"`, and it places that choice in the `cacheScope` field of `ReadResourceResult` or `ListResourceTemplatesResult`.